**When the terminal answers before the phone**

Suppose a Claude Code approval prompt has been forwarded to a chat app, and someone at the keyboard responds while the remote reply is still on its way. The keyboard response is the one that takes effect, and the outstanding remote request is discarded. This can happen because forwarding a prompt never closes the dialog in the terminal. The behavior is part of permission relay, an opt-in capability of two-way channels, which are MCP servers connected to a session and available in research preview.